**Keeping custom transports, auth flows and event hooks working after an SDK upgrade**

Applications often customize how the `anthropic` Python SDK talks to the Claude API by supplying their own transport, authentication flow or event hooks. On 0.x these pieces were built from `httpx`. Upgrading to 1.x breaks that arrangement, since the SDK's HTTP layer moved to a different package. Objects coming back from the SDK are affected just like the ones handed to it. Rebuild all of them from `httpx2`, and declare it in the project's requirements if any file imports it:

```text
httpx2>=2.0
```